An incomplete tool call can be executed after a schema mismatch if your Claude SDK was released before August 26, 2026. Those older versions of the beta tool runner, the SDK's automatic tool loop, may run the failed turn's calls, whereas the runner's normal behavior is to skip them. Upgrading to the latest SDK version is the fix. The turns in question are those that end with the stop reason `schema_enforcement_failed`, which models later than Claude 5.5 can return.